**Which tools a connector widget can use in Claude Desktop**

A widget is an interactive page that a Claude for Government connector shows in Claude Desktop. Without asking the member, it can use two kinds of tools: those not listed in the connector's **Tool policy**, and those that show the **Widget tool** badge and are switched on. It can't use any other listed tool, so a widget button that needs one fails. Removing that tool's row lets widgets use it, at the cost of removing the administrator's rule for it too.